**Q: When I drive a desktop through the Claude Messages API's computer toolset, small text in screenshots is sometimes too tiny to read. Is there an action that gets a closer look at one part of the screen?**

Yes, the `zoom` member of the computer toolset does this. It takes a screenshot of a rectangular region, and the crop is then scaled up to fill the image budget so that fine details become legible. A call arrives as a `tool_use` block, typed `ComputerZoomToolUseBlock`, whose identifying fields are these (`id`, `caller` and `input` are left out of the excerpt):

```json
{
  "type": "tool_use",
  "name": "zoom",
  "toolset_name": "computer"
}
```

The block's `input` is a `ComputerZoomInput` object, which carries the `region` to capture.